The subject is not the only thing an Anthropic federation rule can check on a GitHub Actions identity token. To limit Workload Identity Federation access to the Claude API by repository owner or by Git ref, add those claims to the rule. This example loosens `subject_prefix` to a wildcard, which is appropriate only when several event types from one repository must match, and pairs it with a `ref` constraint:

```json
"match": {
  "subject_prefix": "repo:your-org/your-repo:*",
  "audience": "https://api.anthropic.com",
  "claims": {
    "repository_owner": "your-org",
    "ref": "refs/heads/main"
  }
}
```

The place for such constraints is the `claims` object within `match`.